Beyond the AWS platforms, Resumable Messages is available in four places: the Claude API, Microsoft Foundry, Claude Models on Google Cloud (Anthropic managed), and Claude Models on Google Cloud (Google managed). Its status on each of the four is beta. The feature lets an application resume a Claude turn that paused, and both Google Cloud variants, whether managed by Anthropic or by Google, are included.